The Claude Code requirement for SSH hosts rose to version 2.1.358 in Claude Desktop v20.3155.1 (2026-12-24), while the SSH helper stayed the same as in 19.39161.1. Administrators who install Claude Code on their SSH hosts themselves, or who serve it from their own mirror, had to add 2.1.358 before computers updated. Until they did, sessions on those hosts might not start.